**Q: Claude Tag API, raw HTTP, no SDK. Pagination steps?**

1. Send the list request and read `next_page`, the cursor, from the JSON.
2. Send the request again with that value as `page` (`Page` in the C# and Go SDKs), exactly as received.
3. Leave every other query parameter as it was.
4. Continue until a response contains `"next_page": null`.

Treat the cursor as opaque: never parse it, edit it, or build one yourself. Watch `include_inherited` in particular, the parameter that selects stored or inherited values, because changing it between pages returns `400`. A short or empty page of channels can still carry a cursor, so it doesn't end the loop. The Claude Tag API is in beta and restricted to Claude Enterprise organizations.